A recruiting lead wants to use software to screen résumés and sees it as an efficiency gain. The company's counsel wants to know who gets hurt when it errs.

The aia-generation skill in Anthropic's ai-governance-legal plugin covers this in the "Who's affected" part of its intake for an AI impact assessment. It has Claude ask three questions before writing. First, does the AI's output act on employees, customers or third parties? Second, if the AI produces an error, such as a false positive, a false negative or a hallucination, who bears the harm, and what is the worst realistic case? Third, are vulnerable groups disproportionately in scope? The skill names minors, job applicants, people in financial distress and patients, so a résumé screener raises that last question directly.